**Zoom Phone API: canonical OpenAPI document and base URL**

The Zoom Phone API has its canonical definition in an OpenAPI JSON document at https://developers.zoom.us/api-hub/phone/methods/endpoints.json, according to the Phone reference in the Zoom plugin for Claude (anthropics/knowledge-work-plugins). The API's base URL is:

```
https://api.zoom.us/v2
```

The HTTP methods and paths that the plugin's `phone.md` file lists are generated from the `paths` object of the official Zoom API Hub.